**Management event categories at a glance (CloudTrail, Claude Platform on AWS)**

The Management event class in CloudTrail is for control-plane operations. Two groups of Claude Platform on AWS actions land in it. The first is vault and webhook actions, which hold secrets (vault credentials and webhook signing secrets) and gain from default-on audit logging. The second is organization-scoped control-plane work: workspace, external key, telemetry destination, compliance and rate limit increase request actions. `CreateWorkspace` and `RegisterKey` are examples from the second group.